**Cross-case mode collapse**

Cross-case mode collapse is the situation in which an application's outputs all converge on one style. In an eval of a Claude-powered app, a per-case pairwise judge structurally cannot detect it. The judge compares two candidates for one input at a time, and each converged output can still score "better than baseline". Where this is a risk for the app, the judge should be paired with a programmatic or set-level diversity metric.